**`limits.max_event_read_bytes` treats zero differently**

`limits.max_event_read_bytes` (variable `CMA_LIMITS__MAX_EVENT_READ_BYTES`) sets how many bytes of one thread's events a self-hosted Claude Managed Agents server will read into memory. For some other settings, such as `limits.max_streams_per_session`, `0` means no limit. Here it does not. Zero is the default, and it makes the limit depend on the container's memory limit. The limit is still enforced: a session ends if one of its turns reads a thread larger than the resulting value.